minimal-plugin.md is one of three complete plugin examples that ship with the plugin-structure skill in the plugin-dev toolkit for Claude Code; the others are standard-plugin.md and advanced-plugin.md. The minimal example presents the simplest possible plugin, built from a single command and a minimal manifest, and it explains when this pattern is the one to use.